**Q: How do I unsubscribe from an MCP push event stream?**

It depends on the transport. In the MCP Events extension (SEP-3415, created 2026-10-05), a push subscription is a long-lived `events/stream` request, and you cancel that request.

On Streamable HTTP, abort the request stream. The abort is the terminal signal and no result is sent back.

On stdio, send `notifications/cancelled` with `requestId` set to the `id` of the `events/stream` request.

Either way, the server MUST stop delivering events and release the associated resources. On stdio it MAY follow up with `StreamEventsResult`, the empty final response, but the core protocol says servers SHOULD NOT respond to cancelled requests, so expect it to be omitted and don't block waiting for it.